Printing her params struct with `%+v` hasn't helped a developer whose sheet-music catalogue gets rejected calls from the Claude API. The struct shows Go values, and she needs to see the HTTP message that went out and the one that came back.

The error itself can show both. In the Anthropic Go SDK, `*anthropic.Error`, the type returned for a non-success status code, has two debugging methods: `DumpRequest(true)` yields the serialized HTTP request, and `DumpResponse(true)` yields the serialized HTTP response. Each is converted to a string for printing:

```go
var apierr *anthropic.Error
if errors.As(err, &apierr) {
	println(string(apierr.DumpRequest(true)))
	println(string(apierr.DumpResponse(true)))
}
```

`err` is the error returned by `client.Messages.New()`. Because the methods belong to `*anthropic.Error`, they are available only for errors from the API; a failure to connect has a different type.